Growth Drivers and Valuation Methodology are two written sections in Task 5 (Report Assembly) of the initiating-coverage skill, from the equity-research plugin in Anthropic's anthropics/financial-services repository. Growth Drivers covers 3-5 key drivers with quantified opportunities, a timeline and milestones, and evidence from the financial model. Valuation Methodology explains the DCF (discounted cash flow) analysis with its assumptions, the rationale for the comparables, precedent transactions if applicable, reconciliation and weighting, and the derivation of the price target.